# Worked example: forking a Claude Code session to draft a pull request

Dana started Claude Code in her repository's main checkout. Partway through, the session moved into a linked git worktree checked out on a feature branch. She wants a draft pull request opened while she continues refactoring, so she types:

```text
/fork open a draft pull request with the work so far
```

**What the copy knows.** `/fork` creates a new background session holding the whole conversation up to this point. It has her model, permission mode and effort level, plus the directory she added earlier and her "don't ask again" permission grants. It gets its own row in agent view, the research-preview screen opened with `claude agents`, and her session keeps running.

**When it starts.** Because she supplied a prompt, it begins immediately. A bare `/fork` would have left it waiting until she selected its row and pressed `Space`, or ran `claude attach <id>`.

**Where it runs.** Her session moved into the worktree after starting, so the copy begins back where the session was before the move. Unless it edits in place, any code changes happen in its own worktree there. If its task builds on her work, it is told to base its new branch on hers. It is also told never to enter, edit or run commands in her worktree, whatever the isolation setting.

**What she sees.** One confirmation line gives the copy's state, such as `session running`, its row name and its session ID, ending with `runs in the origin tree`. If she clicks the name, her current session moves to the background, as with pressing `←`, and agent view opens the copy.